**Matching upstream events across MCP server replicas**

With several replicas behind a load balancer, an upstream event can land on a replica other than the one that created the webhook subscription. Every replica therefore has to see the same subscription records, which calls for a shared store whose entries expire. A server running as one process avoids the problem and can keep subscriptions in memory with a TTL. For the scaled case, MCP SEP-3415 (the Events extension, created 2026-10-05) names Redis with key TTL as the obvious fit without requiring it.